A developer runs Model Context Protocol (MCP) clients and servers built with official SDKs in different languages. She hears that a change to the protocol's transports has been accepted, and she wonders whether anyone plans the order in which the SDKs adopt it.

Two groups work on that together. The MCP SDK Working Group coordinates with the Transports Working Group on rollout sequencing when transport SEPs land. A SEP is a proposal made through the process that MCP uses for protocol changes. The close tie exists because transport implementations make up a substantial part of every MCP SDK. The SDK Working Group implements accepted SEPs and does not own specification sections, so its part in her case is the sequencing of the rollout with the Transports Working Group, not the wording of the transport change.